**Q: Surely there's a labeled banner like "SECTOR STATISTICS" above the max, median and min rows in a comps-analysis sheet?**

No. The comps-analysis skill in Anthropic's anthropics/financial-services repository tells Claude not to add a "SECTOR STATISTICS" or "VALUATION STATISTICS" header row to a comparable company analysis. What separates the company data from the statistics is one blank row, left there for visual separation.

In practice, the last company row is followed by a single empty row, and then the five statistics rows begin: Maximum, 75th Percentile, Median, 25th Percentile and Minimum. The same layout applies to both the operating metrics and the valuation multiples.